# Decision guide: Which Claude tool fits the task?

**To brainstorm, build a sheet or share data,** look at Claude Whiteboards, Claude Sheets and Claude Data. Anthropic introduced the three together, and they let users do that work directly in Claude.

**To build a live dashboard,** use Claude Dashboards. Anthropic released it in beta.

**To animate an explainer,** use Claude Motion, which entered beta in the same announcement as Claude Dashboards.

**If you are on the Free plan,** Docs, Slides and Design are open to you. The announcement that put Dashboards and Motion into beta also took these three out of beta and made them available on every Claude plan, Free included.

**If you are a seller working with Salesforce,** the Salesforce in Claude plugin covers four tasks: researching companies, prepping for calls, reviewing pipeline and drafting CRM (customer relationship management) updates.

**If you are a financial advisor,** Claude for Financial Advisors connects Claude to the custodians, portfolio platforms, CRMs and planning tools that you depend on. It also comes with skills tailored to an advisor's daily work.

The choices fall into two groups. Whiteboards, Sheets, Data, Dashboards, Motion, Docs, Slides and Design are defined by the kind of thing being made or shared. The Salesforce in Claude plugin and Claude for Financial Advisors are defined by a profession, sellers in one case and advisors in the other.